To have Claude look at a link during a session in Claude Code, Anthropic's terminal-based coding tool, a user could paste the URL in and Claude could view it. The feature behind this was the web fetch tool, new in release 0.2.53. Its changelog entry reads: "New web fetch tool lets Claude view URLs that you paste in".